A user asks an assistant built on Claude about the weather in San Francisco, California, and gets an apology saying that up-to-date weather information isn't available. Anyone who needed a real-time answer leaves frustrated. The cause is that the application gave Claude no tools, so a question about current conditions hits a wall. The missing feature is tool use, which lets Claude request fresh data and receive it.